**Q: I'm new to the on-call kit and I'm told there's an interview step. What am I going to be asked?**

Phase 2 (Interview) of the `oncall-setup` skill in Anthropic's oncall-kit fills the policy blanks that can't be mined from incident history. The skill tells Claude to cover only these eight blocks, one at a time, offering mined suggestions where it has them:

1. Paging criteria
2. Severity norms: a page, a business-hours ping or a morning log line
3. Escalation owners
4. Deploy windows: how to tell a deploy is in progress
5. Escalation timeout and fallback alerting
6. Alert-rule proposal format and install mode
7. The read-only guarantee, which is a statement rather than a question
8. Lifecycle windows and standing reports

The skill estimates about 15 minutes of questions, and the answers go into `ONCALL.md`.